When the `usage` numbers on Claude API responses look high even for short conversations, the definitions of the tools attached to each request may be part of the reason, because those definitions count toward the context window just as messages do. A developer who wants that space back can defer the definitions. The Claude Platform feature that does this deferring is called the tool search tool.